After someone sends an inquiry, asks for a demo or quote, or takes a download on a WordPress site, the follow-up can include a confirmation, routing to sales and an email sequence that respects consent and has defined rules for when it stops. These drafts come from `wordpress-lead-follow-up-builder` in the WordPress Lead Generation & CRO - Automations.app plugin, a skill that directs Claude to check the actual platform trigger.